**Our site has a "call me back later" button, and I'd love to wire it to a Zoom Contact Center queue. Does the API have anything for booking callbacks?**

It has three operations for scheduled callbacks, all under `/contact_center/queues/{queueId}/scheduled_callbacks/`, according to the partner-built Zoom plugin's Contact Center reference. GET on `supportive_slots` lists the queue's scheduled-callback availability (`Listqueuescheduledcallbacksavailability`). POST on `events` schedules a callback on the queue (`Scheduleacallbackonaqueue`). DELETE on `attendees/{attendeeId}` removes an attendee from a scheduled callback event (`Deleteascheduledcallbackforanattendee`).

```
GET    /contact_center/queues/{queueId}/scheduled_callbacks/supportive_slots
POST   /contact_center/queues/{queueId}/scheduled_callbacks/events
DELETE /contact_center/queues/{queueId}/scheduled_callbacks/attendees/{attendeeId}
```